**Letting a product manage history for thinking blocks**

Who manages the conversation history helps decide whether a developer has work to do for models with preserved thinking. If that job belongs to claude.ai, Claude Managed Agents, or Claude Code, there is none. With the Claude Agent SDK in charge, one condition applies: the system prompt passed to the SDK must not change. An application that never calls a model with preserved thinking has nothing to adjust either. All of these setups can stay as they are with respect to the prefix check, which validates returned thinking blocks.